**The launch command exits and nothing starts**

A release engineer, Tomás, built a long Claude Code command in which `--bg` follows a cluster of combined short flags. No session appears, and the command exits with this message:

```text
Couldn't tell whether --bg is a flag or text here
```

The `--bg` flag starts a session in the background, but the same characters can also be text meant for Claude. Claude Code therefore treats a whole argument as the flag only in a position where a flag can stand: ahead of any bare `--` separator, and not in the spot where another flag expects its value. When the position is ambiguous, as it is after a run of combined short flags, Claude Code starts nothing and exits with that error.

Tomás fixes it by moving the flag to the front:

```bash
claude --bg "<prompt>"
```